Getting Claude's slash commands for design critique, developer handoff, UX copy and accessibility audits takes two steps at the command line. Step one registers Anthropic's marketplace of knowledge work plugins:

```bash
claude plugin marketplace add anthropics/knowledge-work-plugins
```

Step two pulls the design package from that marketplace:

```bash
claude plugin install design@knowledge-work-plugins
```

What these two lines put in place is the Design plugin, which is built primarily for Cowork, Anthropic's agentic desktop application, and also works in Claude Code.